Regulatory documentation for diagnostics still in development has to be drafted and refined, and a testimonial on Anthropic's life sciences page describes an assay development team speeding up that work with Claude. The result claimed is "benefiting more patients by moving faster than a traditional release cycle." The team belongs to one of Danaher's companies, Cepheid.